Hana runs a small agency whose contractors rotate on and off a client's web app. She wants a standing rule for how Claude Code hands work to helpers, but she isn't sure which rules belong in a project-wide file.

Those helpers are subagents, isolated Claude instances that do a task and return only the result, and the file is CLAUDE.md, which Claude reads at the start of every conversation. Anthropic's April 7, 2026 Claude Code subagents guide names three cases where CLAUDE.md suits subagent instructions. The first is when code reviews should always use read-only subagents. The second is when the project has specific research patterns Claude should follow, such as a research pass before every architecture question. The third is when consistent behavior is needed across team members and sessions, which describes Hana's rotating contractors.